**Q: Okay, I have a console exporter in my Go program. I figured I'd pass it straight to the Anthropic client, but apparently I need a "provider"? And where is this `sdktrace` package?**

The exporter goes into an OpenTelemetry tracer provider, and the provider is what you register for the Anthropic Go SDK's spans. As for `sdktrace`, it is an import alias for `go.opentelemetry.io/otel/sdk/trace`, which you write in the import line yourself:

```go
import sdktrace "go.opentelemetry.io/otel/sdk/trace"
```

Build the provider from the exporter and defer its shutdown right afterward:

```go
provider := sdktrace.NewTracerProvider(sdktrace.WithSyncer(exporter))
defer provider.Shutdown(ctx)
```

From there, either call `otel.SetTracerProvider(provider)` or pass `option.WithTracerProvider(provider)` to `anthropic.NewClient`.